Spelling deserves attention when a PHP developer sets up a cloud environment with limited networking for Claude Managed Agents. Named arguments elsewhere in the Anthropic PHP SDK appear in camelCase, such as `apiKey` and `environmentID`, while the environment's array keys use snake_case: `allow_package_managers` and `allow_mcp_servers`. Note also that `type` occurs twice, as `cloud` at the top level and `limited` inside `networking`. The whole array is passed as `config` to `$client->beta->environments->create`.

```php
$config = ['type' => 'cloud', 'networking' => ['type' => 'limited', 'allow_package_managers' => true, 'allow_mcp_servers' => true]];
$environment = $client->beta->environments->create(name: 'my-dev-env', config: $config);
```